An analyst drafting a short profile of companies that use Claude needs to say in a line or two what JetBrains makes and how many people depend on it. Anthropic's interview with JetBrains CTO Vladislav Tankov, dated August 13, 2026, opens with those details. It describes JetBrains as a maker of tools that developers use worldwide, ranging from IntelliJ IDEA and PyCharm to the Kotlin programming language. For scale, the article gives two figures: more than 12.5 million active users, and 88 of the Fortune Global 100. The analyst can quote both numbers with their date, attributing them to Anthropic's August 2026 article.